# Troubleshooting: MCP Client Falls Back to `initialize` Against a Modern Server

**Symptom.** A Model Context Protocol (MCP) client built for both modern servers (revision `2026-07-28` and later, using per-request metadata) and legacy servers (`2025-11-25` and earlier, using an `initialize` handshake) classifies a modern server as legacy after its first request returns an error.

**Likely cause.** The client treats every error as evidence of a legacy server. A recognized modern JSON-RPC error actually identifies a modern server. `UnsupportedProtocolVersionError`, code `-32022`, is one such error, and its `data` holds `supported` and `requested`:

```json
{
  "jsonrpc": "2.0",
  "id": 1,
  "error": {
    "code": -32022,
    "message": "Unsupported protocol version",
    "data": {
      "supported": ["2026-07-28", "2025-11-25"],
      "requested": "1900-01-01"
    }
  }
}
```

**Fix on stdio.** Probe with `server/discover`, and fall back only on errors that are not recognized modern errors.

**Fix on Streamable HTTP.** Attempt a modern request. When a `400 Bad Request` comes back, inspect its body before falling back, because the status code alone does not settle the question.

With either transport, a recognized modern error calls for a retry with a supported version, while anything else identifies a legacy server.

**Check the cache as well.** The era is a property of the server rather than of one request. Clients SHOULD cache the result for the lifetime of the server process (stdio) or origin (HTTP). They MAY persist it across restarts of the same server configuration, re-probing if the cached assumption later fails.